The telehealth client app is the first iOS scenario in the Meeting SDK skill of the partner-built Zoom plugin for Claude, found in Anthropic's knowledge-work-plugins repository. In this design the user joins the meeting as an attendee, with strict permission prompts. The app relies on waiting-room and status callbacks to provide a guided UX (user experience), and it records app-level diagnostic events so they can be used for support triage.